How can you tell whether a new proxy route passes end-customer attribution through to the Claude API? A missing user profile ID merely leaves the request unattributed, so ordinary traffic won't reveal a gap. Send a deliberately broken value such as `not-a-profile` over the route, then send the same request with a real `uprof_` ID. If the broken value succeeds, the API isn't reading the ID on that route. The result that confirms delivery is a success for the real ID and, for the malformed one, a `400`, which unrecognized IDs also receive.